**Q: I keep seeing "Office Hours with Boris Cherny" mentioned. What is it, and who is Boris Cherny?**

It is a conversation series on claude.com. Boris Cherny, who created Claude Code at Anthropic, talks with technical leaders to find out what is changing for their engineering teams as they rethink how they work with AI. The topics range from how teams build with Claude Code to organization design and the shifting workflows that come with it. Featured guests include the CTOs of Uber, Salesforce, Shopify, Ramp and DoorDash, Stripe CEO Patrick Collison, and Niklas Gustavsson, Spotify's Chief Architect and VP of Engineering.